**Q: "Connection" in @Claude config: meaning?**

It means an authenticated link to an external service. That is how the `config-guide` skill of the claude-tag-troubleshoot plugin defines the term in its description of the configuration model for @Claude, the agent that answers when tagged in a connected chat surface such as Slack. The guide describes two kinds. OAuth-based connections, with Google Workspace as the example, take the admin through the provider's consent flow and store the resulting token as a credential. MCP connections attach an MCP server to sessions, which makes that server's tools available. An admin adds either kind to a selected identity profile, which then carries the integration.